**Q: Is there a kill switch for Claude Tag? I need everything in Slack stopped, DMs too.**

Yes. Turn off `Enable Claude Tag` at the top of the Claude Tag admin page. On the earlier admin page, the same switch is labeled `Enable Claude Tag for your organization`. With it off, everything Claude Tag does stops, direct messages included, and this is an enforced control rather than guidance.

On an Enterprise plan, while the switch is off, every mention and DM gets a reply saying that Claude Tag has been turned off for your organization, and an Owner can turn it back on. Don't confuse it with `Enable Claude Tag in Slack` on the Slack page, which is a different switch.